**Self-test: five multiple-choice questions on Claude Managed Agents with the Go SDK**

All questions concern the beta Managed Agents calls under `client.Beta`.

**1.** A custom tool call arrives with `evaluated_permission` set to `deny`. The client (a) returns a result that says "refused", (b) does nothing with the call, (c) runs the tool silently.
*Answer: b.* A denied call is not executed, and no custom tool result is sent for it.

**2.** A webhook handler has run `event, err := client.Beta.Webhooks.Unwrap(rawBody, r.Header)`. What remains? (a) signature checking, (b) parsing, (c) branching.
*Answer: c.* `Unwrap` verifies and parses, and the handler then switches on `event.Data.Type`.

**3.** For live previews, which events go to `Accumulate` on an `anthropic.BetaManagedAgentsEventAccumulator`? (a) all of them, (b) only `event_delta`.
*Answer: a.* The `event_delta` is the moment to read, using `acc.AgentMessageText(event.EventID)`, which yields the text so far.

**4.** A session must use the local file `data.csv`. Its file resource points to (a) the local path, (b) the open handle, (c) an uploaded file's ID.
*Answer: c.* Open the file with `os.Open("data.csv")`, defer `csvFile.Close()`, call `client.Beta.Files.Upload(ctx, anthropic.BetaFileUploadParams{File: csvFile})`, and use the returned `file.ID`.

**5.** How are async tools enabled in the `anthropic.BetaSessionNewParams` passed to `client.Beta.Sessions.New`? (a) a boolean, (b) an empty struct in a union variant.
*Answer: b.* It sits beside `Agent` (`OfString: anthropic.String(agent.ID)`), `EnvironmentID: environment.ID` and `Resources`:

```go
AsyncTools: anthropic.BetaManagedAgentsSessionAsyncToolsParamsUnion{
    OfEnabled: &anthropic.BetaManagedAgentsSessionAsyncToolsEnabledParams{},
},
```